**Code review: a follow-up that loses its context (Anthropic API, Python)**

The submitted script uses these helpers, with `client` and `model` defined elsewhere:

```python
def add_user_message(messages, text):
    messages.append({"role": "user", "content": text})

def add_assistant_message(messages, text):
    messages.append({"role": "assistant", "content": text})

def chat(messages):
    message = client.messages.create(
        model=model,
        max_tokens=1000,
        messages=messages,
    )
    return message.content[0].text
```

The lines under review are:

```python
first = []
add_user_message(first, "What is quantum computing?")
answer = chat(first)

second = []
add_user_message(second, "Write another sentence")
final_answer = chat(second)
```

**Comment 1.** The list `second` starts empty, so the second request contains only "Write another sentence". Claude has no memory of the quantum computing discussion and cannot tell what the follow-up refers to. It will produce a sentence on a random topic.

**Comment 2.** The variable `answer` is never stored in a history. A multi-turn exchange with the Anthropic API follows four steps: send the opening user message, record Claude's response as an assistant message, append the follow-up as another user message, and send the entire history. This script skips the second step and never sends the entire history.

**Suggested rewrite.** Keep one list for the whole conversation:

```python
messages = []
add_user_message(messages, "Define quantum computing in one sentence")
answer = chat(messages)
add_assistant_message(messages, answer)
add_user_message(messages, "Write another sentence")
final_answer = chat(messages)
```

Here the list begins empty, Claude's answer enters the history ahead of the follow-up, and the last line resends everything. Given that full context, Claude treats "Write another sentence" as a request to extend its definition of quantum computing.